`/pre-meeting`, the meeting-prep skill in Anthropic's Claude for Financial Advisors plugin, reads the document inventory kept by the estate platform, such as Wealth.com. It directs Claude to pull only the documents that were uploaded within the review window, meaning the period that the client review covers, and to record each one with its type and dates. This differs from the tax look-back report on the same platform, which is pulled for the most recent filed tax year regardless of the review's timeframe.